### Guaranteeing that a polling job stops on time

A job that polls Claude Managed Agents events with its own Python HTTP loop may need a firm end time. Settings such as `timeout=(5, 60)` in `requests` or `httpx.Timeout(120)` cannot supply one, since they are per-chunk read timeouts that start over with each byte received. The deadline has to come from your own code. Either measure elapsed time in the loop with `time.monotonic()` and bail out explicitly when the limit passes, or wrap the call in `asyncio.wait_for()`.